Three length limits apply to the text fields when a Claude Managed Agents deployment (beta) is updated: 256 characters for its human-readable name, 128 for the ID of the environment where sessions run and 2048 for its description. Only the description can be removed, using either null or an empty string:

```json
{"description": ""}
```

The name must be non-empty, and both it and the environment ID cannot be cleared. On the Claude API's Update Deployment endpoint, `POST /v1/deployments/{deployment_id}`, these fields are `name`, `environment_id` and `description`.